**Is there an SEO plugin I can add to Claude?**

Yes. OpenSEO is a plugin for search engine optimization (SEO) that appears in the Claude marketplace on claude.com, where its tagline reads "SEO made simple." The listing page carries an "Add to Claude" link, which is how you bring it into Claude. According to the listing, OpenSEO handles keyword research, competitor research, backlinks, site audits and more, and it can connect to Google Search Console and Google Analytics.